A coding assistant built on Claude may send a style guide that is edited once a year, a project summary that is regenerated daily, and a question that differs on every call. Caching each slower-moving section separately means choosing where the cache points fall, and automatic caching, which picks the last cacheable block by itself, leaves no such choice. The Messages API feature for this job is the explicit cache breakpoint: a `cache_control` field attached directly to an individual content block. It is the option for fine-grained control in Claude prompt caching.